# How to Run a Product-Market Fit Diagnostic with Claude

Anthropic's guide "The Founder's Playbook: Building an AI-Native Startup" includes an exercise in its MVP stage chapter for founders whose minimum viable product is not gaining ground. The chapter defines evidence of product-market fit (PMF) as proof that a specific, identifiable group of users values the product enough to return to it, pay for it, or tell others about it.

**Step 1: Check that the condition is met.** The exercise applies once you have completed three or more iteration cycles without meaningful movement toward your PMF benchmarks. At that point, the guide recommends using Claude to run a diagnostic before you decide what to do next.

**Step 2: Gather three inputs.** Give Claude the following:

- your retention data
- your user feedback
- your original problem hypothesis

**Step 3: Ask three questions.** The guide words them this way:

1. "Is there a segment in this data responding differently than the rest?"
2. "Is the gap between designed value and experienced value a positioning problem or a product problem?"
3. "What would have to be true for the current product to find genuine PMF, and is that scenario realistic given what you're seeing?"

Each question looks at a different place. The first directs attention to the audience. The second concerns the difference between the value you designed and the value users experience. The third has two parts: it asks for the conditions under which the current product would succeed, and then tests those conditions against what you have observed.